**Q: Two policies, two AWS accounts (ours and the customer's). For EFS on Bedrock, does `aws:SourceAccount` change depending on who owns the storage?**

It stays the same. For Enterprise Frontier Safeguards (EFS) on Amazon Bedrock, set `aws:SourceAccount` to the platform's AWS account ID, the platform being your company, which serves Claude to its own end customers through Bedrock. The end customer's account ID isn't used for this value.

The setting belongs in both places: the S3 bucket policy and the KMS key policy. Ownership makes no difference. If you hold the bucket and key, you use your own account ID. If the end customer holds them, give them your platform's account ID so that they can put it in both of their policies.